Only MANUAL and SNAPSHOT lists in HubSpot accept calls that add or remove members; a DYNAMIC list does not. Either call sends an array of record IDs. Looking up a list by name uses a search body with `query`, `offset` and `count`, and a `GET` on its memberships returns the IDs of the records it holds. These groupings of contacts, companies and other records serve marketing segmentation and are called Lists (v3), documented by the `hubspot` plugin in Anthropic's `claude-tag-plugins` repository.

```
# body: [recordId, ...]
PUT /crm/v3/lists/{listId}/memberships/add
PUT /crm/v3/lists/{listId}/memberships/remove

# body: {query, offset, count}
POST /crm/v3/lists/search

GET /crm/v3/lists/{listId}/memberships
```